"How long until this pays for itself?" a finance controller asks when a proposal for AI tools lands on her desk. A data point comes from Olga Pirog, Global Head of Data and AI Transformation at IG Group, a global online trading and financial services firm. In Anthropic's guide "Claude for the financial industry," Pirog said: "We achieved full ROI within the first three months." ROI means return on investment. She named three sources of that return: productivity improvements, speed-to-market gains, and agency cost reductions. Pirog also said that "in some use cases, productivity increased by 100%," which she called beyond her wildest expectations. The controller should note that this is Pirog's own claim about IG Group, and that the 100% increase applies to some use cases only.